The Decision Tree Navigation skill in Anthropic's bio-research plugin recommends a schedule with one cadence for each of its four altitude levels. Level 1 work (experiments, coding, analysis) happens daily. Level 2 evaluation is weekly, takes 1-2 hours and ideally falls on Friday afternoon. Level 3 field review, which means reading new papers and attending seminars, is monthly. The Level 4 career check-in is quarterly and is held with a mentor.